**Can my agent update mention only the field I'm removing?**

*Claude Managed Agents, agent on Claude Opus 4.8 with `speed: "fast"`. I figured I'd send a minimal patch and my other model settings would carry over.*

Don't send a minimal `model` object. After fast mode was removed for Claude Opus 4.8 on November 30, 2026, the update for staying on that model had to send a `model` object that leaves out `speed` and repeats each setting you want to keep. Read the agent's current model settings first so that you can restate them.

There's also a second step. The update creates a new agent version, and to use that version you make the same changes as when a model is retired. Repeat both steps for each affected agent.